1 KiB is the most text a decider may put in a verdict's reason, such as the `reason` of this deny:

```json
{"t":"verdict","id":7,"action":"deny","status":451,"reason":"not here"}
```

When the decider, the external process ruling on requests, allows one instead, the list in `removeHeaders` stops at 190 names and 64 KiB, while `setHeaders` must fit the limits that govern incoming requests. Everything is measured in UTF-8 bytes. Going over is a protocol break under version 1 of the decider protocol used by srt-proxy, the standalone proxy in Anthropic's Sandbox Runtime.